**Q: How do I spot stalled deals in ActiveCampaign from Claude?**

Use the pipeline review command that comes with the ActiveCampaign plugin for Claude:

```
/deal-pipeline-review
```

This slash command reviews the structure of the deal pipeline and surfaces three views of the deals in it: deals by stage, top deals by value and likely stuck deals. The third view addresses stalled deals, and the plugin's listing qualifies them as "likely" stuck. The same command also shows how deals are spread across stages and which ones carry the highest value.